# Troubleshooting server-side fallback on the Claude API

Server-side fallback (beta `server-side-fallback-2026-07-01`) lets the Claude API retry a refused request on a different model and send back one response. Problems tend to fall into three groups.

**The request didn't fall back.** Check these causes:

- The request has the beta but no `fallbacks` field.
- The failure wasn't a refusal from a safety classifier, which is the only trigger.
- The refusal's category is excluded from server-side fallback.
- With `"default"`, the category has no recommended model, or the model was dropped silently because you can't access it and no other remained.
- The API accepted a schema that it can't enforce on a fallback model, so that model and later entries were never tried.
- The refused call was a model call made by one of your tools. `fallbacks` covers only its own request.

**The response came from an unexpected model.** With `"default"`, the refusal's category picks the model, and Anthropic sets that routing and can change it. With a list, entries run in order, one attempt each, so a later entry may have answered. Name your models if you want to choose them. In a streamed response, your application can mark where another model takes over and identify the one that answered.

**The `fallbacks` field caused an error.** A 400 error results from a list outside 1–3 entries, or from an entry key other than `model`, `max_tokens`, `thinking`, `output_config`, and `speed`. It also results from `"default"` under `server-side-fallback-2026-06-01`, and from any `server-side-fallback` beta other than those two. The request must also be valid as a direct request to every named model, which the API checks before the first model runs.